**I switched my Messages API code to Claude Sonnet 5.6 and now get 400s. What should I check?**

Check five things, because a Messages API request to Claude Sonnet 5.6 (`claude-sonnet-5-6`) can return a 400 error when it violates any of them:

1. **Thinking:** leave out `thinking` or set its type to `"adaptive"`. Disabling thinking and setting a thinking budget are both unavailable.
2. **Earlier turns:** if you send thinking blocks back, leave everything that precedes them untouched.
3. **Tool choice:** pick `auto` or `none`. Forcing a tool with `any` or `tool` is out.
4. **Sampling parameters:** drop `temperature`, `top_p`, and `top_k`.
5. **Prefill:** the `messages` list must not finish with a prefilled assistant turn.

If a framework or gateway adjusts requests by model ID, use a release that recognizes the new ID, since otherwise it might send rejected settings.